Priya, who owns a yoga studio, reads her business report one morning and notices the list of urgent emails is missing. There is no error message in the main text, and she wonders whether something broke.

This is how the business-pulse skill in Anthropic's Small Business plugin handles a failed Gmail call. The skill builds a report called the pulse, and its Watch List draws on mail threads. Gmail authentication can be flaky, so when the Gmail call errors, the skill tells Claude to skip the Watch List silently, add "Gmail unavailable" to the appendix, and keep the error out of the pulse body. Priya's explanation is therefore in the appendix: if it says "Gmail unavailable," the mail search failed on that run and the Watch List was left out for that reason.